**Q: We export Claude Code telemetry with OpenTelemetry. Can I see which slash commands people run and what effort level a request used?**

Yes, Claude Code 2.1.117 added both. For slash commands, `user_prompt` events gained two fields, `command_name` and `command_source`. For effort, an `effort` attribute was added to `cost.usage`, `token.usage`, `api_request` and `api_error`, and it is included when the model supports effort levels.

One condition affects what your dashboards show. The names of custom commands and MCP commands are redacted unless you set this environment variable:

```bash
OTEL_LOG_TOOL_DETAILS=1
```

Without it, those custom and MCP command names stay hidden in the exported events.